**Fixing "cannot instantiate abstract class" in Zoom SDK code**

"Cannot instantiate abstract class" has a four-step fix in the Windows Meeting SDK guide of the partner-built Zoom plugin (`anthropics/knowledge-work-plugins`). First, read the compiler error carefully, since it lists the missing methods. Second, look up each method's signature in the SDK header file. Third, add the method to both the .h and .cpp files. Fourth, use the `override` keyword so that signature mismatches are caught.